`stop tunnel-client` followed by `down` retires the first Compose project at the end of a no-gap change to a Claude Enterprise MCP tunnel on Docker Compose. With that project's name in the shell variable `OLD`, the final command begins:

```bash
docker compose -p "${OLD:?}" stop tunnel-client && docker compose -p "${OLD:?}" down
```

The tunnel client stops first, and the project is removed afterward. Run it only once the new project has passed its tool-call test. The rest of the command records the new project's name in `.env`.